**Chat and Cowork unified: the reporting line**

Chat and Cowork unified is the line in a Claude Team organization's usage reports that holds activity from the new unified Claude experience, which merges chat and Cowork into one conversation. Once a member has access to that experience, their chat and Cowork usage is reported under this line and no longer under Chat or Cowork. The line works like a new folder for the same work. Filing usage there has no effect on how the usage is counted or how it is billed.